Waiting for a whole new asynchronous batch makes little sense when, say, three requests out of a large Claude Message Batch were declined by a safety classifier. Those three still need to go to another model, but nothing requires them to travel in a batch again. For a small number of refusals, the quicker route is to skip the batch wait and send them as normal, direct Messages API requests.